# Questions about signing in to Claude Code with a Console account and no API key

These answers apply to Claude Code v2.1.242 or later.

**What are the two Console choices at `/login`?**
The one labeled `(recommended)` is **Sign in with your Console account**. It creates no API key and keeps the sign-in's OAuth token as an Anthropic profile. The one labeled `(legacy)` is **Create an API key**, which generates a Console API key and stores it alongside your other credentials. Either way, you sign in to the Claude Console in the browser. Where the organization has turned off sign-ins without an API key, **Create an API key** is the choice you must make.

**Will my claude.ai login survive?**
No. The keyless sign-in signs you out of any claude.ai login stored on the machine.

**How do I undo it?**
Run `/logout`. It removes the credential that this sign-in wrote and also revokes it.

**How can I see what I ended up with?**
Run `/status` and look for the `Profile` row. The credential follows the same rules as every other Anthropic profile, including its rank against other credentials and how features that need a claude.ai login treat it.

**Can settings hide the keyless choice?**
Yes. It is absent if any settings file sets `forceLoginOrgUUID` or sets `forceLoginMethod` to `"claudeai"`. It is also absent when a managed settings file, MDM profile, or cached server-managed settings exists but Claude Code can't read it and no other managed source provides a policy. Running against a cloud provider, such as Amazon Bedrock, Google Cloud's Agent Platform, Microsoft Foundry, or Claude Platform on AWS, removes it too.